Tomasz manages a legal department with specialists in several areas and has to decide which colleagues would get use out of a tool for AI-related legal work.

Anthropic's `ai-governance-legal` plugin, in the claude-for-legal repository, names four roles and their primary workflows. Privacy counsel or AI governance counsel use it for impact assessments, vendor AI review and regulatory gap analysis. Product counsel use it for use case triage and for launch reviews that have an AI component. The GC (general counsel) or legal ops use it for AI policy governance, escalation and board-level issues. Procurement or legal staff use it for vendor AI contract review. Tomasz can match his people to those roles: the contracts manager who works with purchasing fits the last one, and the lawyer who clears product launches fits the second.